Ask first what the code is meant to do. If it will invite members to a Claude Console organization or read that organization's usage, it is doing management work, and the credentials to look at are Admin API keys and tokens. If it will send Claude a message or otherwise call Claude from an account or organization at `platform.claude.com`, pick among four methods: a Developer API key, App Attest, Workload Identity Federation or CLI sign-in.